**Quick one: any precondition for removing a Claude Managed Agents environment outright with the Java SDK?**

Yes, one: no session may reference it. The beta call is

```java
client.beta().environments().delete(environment.id());
```

and it is possible only for an environment that no Managed Agents session points to. A session references an environment when it was created with `.environmentId(environment.id())` on `SessionCreateParams.builder()`.

When sessions still reference the environment, deletion isn't available. The Anthropic Java SDK offers `client.beta().environments().archive(environment.id())` as the other route: it makes the environment read-only and lets existing sessions continue. Sessions have their own delete call, `client.beta().sessions().delete(session.id())`, separate from the environment's.